**How can I tell which workspace a Claude API call ran in?**

*We have several workspaces and a pile of keys. Is there anything in the response that says where a call landed?*

Yes. Claude API responses carry an `anthropic-workspace-id` header next to `request-id` and `anthropic-organization-id`. A workspace is a subdivision of your organization for projects, environments or teams, and the header holds the `wrkspc_`-prefixed ID of the one that your API key or access token resolved to. Calls that run in the organization's default workspace get the header too, with that workspace's own ID.

```http
HTTP/1.1 200 OK
request-id: req_018EeWyXxfu5pfWkrYcMdjWG
anthropic-organization-id: 0d0e7a3b-52f1-4c7e-9a51-3f6f2f7c1b9e
anthropic-workspace-id: wrkspc_01JwQvzr7rXLA5AGx3HKfFUJ
```